**Downloading a file on Claude Platform on AWS: same curl as the direct API?**

*We moved to Claude Platform on AWS. I figured I could keep my bearer-token curl for file downloads and just swap the hostname. Is that right?*

More changes than the hostname. On Claude Platform on AWS, the Download File request is signed with AWS SigV4 using your AWS credentials, and it carries a workspace header:

```bash
curl https://aws-external-anthropic.$AWS_REGION.api.aws/v1/files/$FILE_ID/content \
    -H 'anthropic-version: 2026-10-21' \
    --aws-sigv4 "aws:amz:$AWS_REGION:aws-external-anthropic" \
    --user "$AWS_ACCESS_KEY_ID:$AWS_SECRET_ACCESS_KEY" \
    -H "x-amz-security-token: $AWS_SESSION_TOKEN" \
    -H "anthropic-workspace-id: $ANTHROPIC_AWS_WORKSPACE_ID"
```

The region appears in both the host and the `--aws-sigv4` string. The access key pair goes in `--user`, the session token in `x-amz-security-token`, and the workspace ID in `anthropic-workspace-id`. Only tool-generated files, such as code execution output, can be downloaded.